Kenji maintains a small admin tool for a university research lab. He is adding a function that fetches one person's membership in a Workspace, and he has been calling the result `MemberThing` in his notes. He would rather use the real name so that the next maintainer can find it.

The Claude API's Get Workspace Member endpoint returns a `BetaWorkspaceMember` object. The endpoint belongs to the beta organization section of the API reference and is called with `GET /v1/organizations/workspaces/{workspace_id}/members/{user_id}`. A successful example reply looks like this:

```json
{
  "type": "workspace_member",
  "user_id": "user_01WxYzAbCdEfGhJkMnPqRsTu",
  "workspace_id": "wrkspc_01AbCdEfGhJkLmNpQrStUvWx",
  "workspace_role": "workspace_admin"
}
```

Kenji renames his placeholder to `BetaWorkspaceMember`. That is the name of the return type, while the `type` field inside the example JSON carries the value `"workspace_member"`.